**My renewal was refused over a hidden comment. Does the end date pause while I wait for Anthropic?**

*I figured the block would at least lift once the attestation expires.*

Neither happens. On the Security posture page in claude.ai, a renewal refused because of a hidden or unloadable comment leaves the attestation's end date where it was. If the attestation has an end date and that date arrives while you are waiting for an answer, the attestation ends.

Ending does not erase it: Anthropic continues to store both the attestation and its comment. Reaching the end date also does not lift the refusal, so waiting for expiry is not a way to get the save accepted.